A recruiter's automation reads job board pages, but she cares about one panel, the list of applicants, and not the navigation and sidebars around it. She asks how to read just that part.

In the beta Messages API of the Claude Platform, the browser toolset's `read_page` tool returns a structured accessibility tree, and its `ref` parameter decides where that tree starts. `ref` is an element reference, a label such as `ref_7` returned by an earlier `read_page` or `find` result. With `ref` set, the tool reads the subtree under that element. With `ref` omitted, it reads from the page root. A first read without `ref` can supply the panel's reference, and a second read then targets it:

```json
{ "ref": "ref_7" }
```

References go stale after navigation or a major re-render.